Anthropic's clinical-trial-protocol skill, found in the anthropics/healthcare repository, sets out the response to a confidentiality breach in a clinical trial. The breach is reported to the sponsor, to the institutional review board (IRB) and, if they are identifiable, to participants. Mitigation measures are implemented. The relevant authority is also notified, which is OCR (the Office for Civil Rights) for HIPAA and the supervisory authority for GDPR.